**How precise is `list_cost`? I want to compute remaining budget from it.**

It's good to about half a cent. In Claude Managed Agents (beta), `list_cost` is the session's consumption priced at public list rates, and the figure reported on the session and in its events is in whole cents, rounded to the nearest cent. Budget enforcement doesn't use that rounded number. It checks the exact, unrounded list cost, so the reported value can read up to half a cent above or below the amount being enforced. A reported `"80"` could correspond to an exact cost slightly under or slightly over 80 cents. Subtracting `list_cost` from `max_list_cost` (the cap) gives a useful estimate of remaining budget, but not an exact one.